**The wait tool's availability rule in the Messages API**

The wait tool, whose name is always `wait`, carries an availability rule in Claude Messages API requests that use async tools. Whenever `messages` hold a running result (a `tool_result` with `status: "running"`) or a late result (a further result for a call that already had one), the tool must be available after the last message. The rule keeps applying after every call has ended. A violation returns a 400 `invalid_request_error` whose message includes `must leave the wait tool available after its last message`.